No measurable gain on Claude Opus 5, and a single modest gain on Claude Sonnet 5, is all that refreshing the 5-minute prompt cache delivered against the 1-hour duration on August 23, 2026. The Claude Sonnet 5 gain was 7.7% when 5% of turns were paused, and it shrank to about nothing at 10%. Once each turn was preceded by a wait of 6 minutes or longer, both models paid more than they did on the 1-hour cache. The refreshes in question were keep-alive requests, always sent with `max_tokens: 1`.